**Telling Claude about its limits: token budgets and clocks**

Two cost levers on the Claude API work by giving the model information. A *task budget* shows Claude how many tokens a task may use, and an *elapsed-time clock* shows it how long the task has been running. Claude adjusts its own pace in both cases, and both exchange some quality for lower cost.

The task budget, a beta feature that only some current models support, is the budget control that saves money, because the model sees the allowance and paces itself against it. It steers and does not stop: the figure is advisory, so an application has to check on its own workload that Claude keeps to it. The value has limits too. A budget below the documented floor is rejected, and a very tight one can produce refusal-like behavior.

The clock suits applications where wall-clock time matters. The application tells Claude that time is important and reports how much has passed. Anthropic's published runs with this lever finished sooner and cost less per task, and they paid a small amount of score for it. Those results are directional, so the lever is validated on the project's eval like any other tradeoff.

The two are delivered differently. A task budget is set once, on the first request, since changing it in the middle of a task invalidates the prompt cache. The clock keeps moving, so each reading is appended as a new message after the newest user message. Where the model accepts a mid-conversation system message, the reading takes that form. Rewriting the `system` prompt to hold the current time is the wrong method.